A genome that does not match the species and adapter contamination, which is checked in FastQC, are two things to rule out when an nf-core RNA-seq run shows a low alignment rate. Switching aligners with `--aligner hisat2` is a third option. All three steps appear in the RNA-seq part of the troubleshooting reference that accompanies the nextflow-development skill in the bio-research plugin of Anthropic's knowledge-work-plugins repository.